An engineer who usually works on industrial control software has been asked to add live video to a Windows support tool. With an empty C++ header open, she needs to know which lines belong at the top before she declares a class that uses window handles and Zoom's types.

The `VideoCanvasManager.h` header in the Zoom plugin's Windows video-rendering example, found in Anthropic's knowledge-work-plugins repository, opens like this:

```cpp
#pragma once
#include <windows.h>
#include <map>
#include <vector>
#include "zoom_video_sdk_interface.h"

USING_ZOOM_VIDEO_SDK_NAMESPACE
```

It includes `windows.h` and `"zoom_video_sdk_interface.h"`, along with the standard `<map>` and `<vector>` headers, and then uses the `USING_ZOOM_VIDEO_SDK_NAMESPACE` macro. After these lines comes the declaration of `VideoCanvasManager`, a class that subscribes to self and remote video through the Zoom Video SDK's Canvas API. Its declaration refers to types such as `HWND`, `IZoomVideoSDK`, `IZoomVideoSDKUser` and `IZoomVideoSDKCanvas`.